**Q: Are coordinates in Claude's computer use tool physical display pixels? I assumed so, origin bottom-left like my graphics library.**

Neither assumption holds. In `computer_toolset_20260801`, positions are pixels of the full-display screenshots that your application returns, and the origin is the top left. That space applies to `coordinate`, `start_coordinate` and `region`, and also to the position that `cursor_position` reports.

Screenshot pixels match display pixels only when you send screenshots unscaled. If you shrink them first, scale Claude's values back up before acting on the real display. Suppose you reduce a 2400-pixel-wide display to a 1600-pixel-wide image, a factor of 1.5 in both directions. A click that Claude requests at `[400, 200]` then belongs at `[600, 300]` on the display.